How much of a working day does manual data entry really consume at an advisory firm? An operations manager trying to size the problem for her own team can look at figures from Dodds Wealth, a customer of Nevis, the Claude-powered AI platform for wealth management. Michael Dodds, President and Financial Advisor at Dodds Wealth, described two layers of the work: "Each of our advisors spends 1-2 hours each day managing data input into our CRM. Then each member of our ops team spends 2-3 hours each day inputting that information into our custodial platform." The same information is therefore handled twice, first by advisors and then by operations staff. Dodds added: "Nevis is fixing that. It's a strategic step forward for our growth." These numbers are his account of his own firm.